**Can I jump from the terminal into the Claude Desktop app, ideally with the conversation I was just in?**

With Claude Code v2.1.285 or later, `--desktop` opens the Claude Desktop app on the current directory and exits without starting a session in the terminal:

```bash
claude --desktop
```

If you have a Claude subscription, you can bring a session along by adding `--continue`, or `--resume` with a session ID:

```bash
claude --desktop --continue
```

Beyond those, the flag takes no prompt and no other flags except `--verbose` and the `--debug` flags. It follows the `/desktop` requirements, which set the supported platforms, sign-ins, and their minimum versions.